# Decision Guide: Does Grant Guardian Fit a Funder's Need?

Grant Guardian, built with Claude by the Patrick J. McGovern Foundation (PJMF), supports financial due diligence, the process of reviewing nonprofit finances before awarding grants. Each question below is answered from the Claude Enterprise case study on PJMF.

**Do staff without specialized financial training review documents in mixed formats?**
This is the situation the tool was built for. The case study says many organizations work this way, that the step lacks standardization across the industry, and that the outcome is slow manual work with potential errors.

**Is the goal less manual effort and more consistent reviews?**
The reported results address both. The case study says the tool eliminated hours of transcribing and cross-checking financial documents, replaced inefficient spreadsheet processes prone to manual error, and produced consistent evaluation standards across all grant reviews.

**Does the funder have its own philosophy about risk?**
Evaluation parameters are configurable. A funder that supports emerging organizations can change the settings so that newer nonprofits are not automatically marked high-risk for having shorter financial histories.

**Is the funder looking for an automatic approval or rejection?**
Grant Guardian does not supply one, and PJMF does not position it as the deciding factor. Nick Cain, PJMF's Vice President of Strategy & Innovation, explained: "We're not trying to spit out a single composite score that says yes or no. We're trying to standardize the process of identifying areas where you need to clarify or have deeper conversations with the nonprofit you're considering supporting."